**Memo to a finance partner: which Claude Managed Agents cost number we report**

You asked why the per-thread lines in our spreadsheet disagree with the total we send you for each multiagent session, meaning a session in which several threads do the work. The short answer is that we report the session's `list_cost`, and it is the authoritative figure.

Each thread has its own `usage` with a `list_cost` and an `active_seconds` value. Those thread costs are not parts that sum to the whole, for two reasons. The session figure additionally includes session running time, and each figure is rounded independently of the others. The gap you noticed is therefore expected.

Running time deserves a note of its own. Runtime cost is priced on the session-level `active_seconds` value reported in the `session.usage` event. When threads work at the same time, the overlapping period counts only once in that value, so adding the threads' seconds together is also the wrong way to estimate it.

You also asked how we limit spending. Each session is created with a budget, whose amount is expressed in cents: "500" means $5. The platform compares consumed list cost with the cap before each model request and pauses the work if the cap has been reached. This is the recommended approach, in preference to a script of ours that polls usage and interrupts the session.

When a session pauses at its cap, our service already has the number you need. A `session.usage` event comes through the session stream immediately before the session goes idle with `stop_reason: budget_reached`, so the final cost of that work is recorded without a further fetch.